**Knowing when to start capturing raw meeting data**

Raw data capture begins once the application is actually inside the meeting, which the Zoom Meeting SDK for Windows reports as `MEETING_STATUS_INMEETING`. The zoom-meeting-sdk-windows skill in the partner-built Zoom plugin routes that status to an `OnInMeeting` function. Its example also handles `MEETING_STATUS_CONNECTING` while joining and `MEETING_STATUS_ENDED` when the meeting finishes. All three statuses reach a class that inherits from `IMeetingServiceEvent`, through its override of `onMeetingStatusChanged(MeetingStatus status, int iResult)`.

```cpp
void OnInMeeting() {
    std::cout << "In meeting now!" << std::endl;
    // Start raw data capture here
}

class MeetingServiceEventListener : public IMeetingServiceEvent {
public:
    void onMeetingStatusChanged(MeetingStatus status, int iResult) override {
        if (status == MEETING_STATUS_INMEETING) {
            if (onInMeetingCallback) onInMeetingCallback();
        }
        // ...
    }
    // ...
};
```